A consultant new to insurance has to tell a client where automation would matter most, and the business looks like a tangle of departments. Bill Pieroni, DXC Technology's Global AI, Strategy & Growth Executive, reduces it to two decisions in Anthropic's case study on DXC. The first is underwriting: whether to take a risk and at what price. The second is claims: what to pay and when. He calls them "two decision points which drive 100% of the value this industry creates for its shareholders, its policyholders, and society as a whole." By Pieroni's estimate, 70% of those decisions rest on human judgment rather than structured rules. The volume is large as well. "For an average carrier, millions of these decisions are made in less than an hour," he said.